The example Create Deployment response in the Claude API's Managed Agents beta (`POST /v1/deployments`) shows a deployment that is active, has no pause reason and has not been archived. Its `async_tools` setting is disabled, and its `metadata` and `resources` are empty. These are the six values as they appear in that example:

```json
{
  "status": "active",
  "paused_reason": null,
  "archived_at": null,
  "async_tools": {"type": "disabled"},
  "metadata": {},
  "resources": []
}
```